The `disable` skill of legal-builder-hub, a plugin in Anthropic's claude-for-legal GitHub repository, includes the safety rule "Confirm before renaming." The skill disables a community skill by renaming files such as `SKILL.md`, and under this rule Claude does not begin until two things have happened. It shows the user the paths, and it receives an explicit `yes` in reply.